Calls such as `tools/call`, `tools/list`, and `initialize` travel from the Claude API to an MCP server, and since December 15, 2026, API tracing has covered them. Notifications are traced as well as requests, whether they come from a Managed Agents session or the Messages API. The server side can connect to the trace because the `traceparent` it gets references the span for that message, known as an MCP client span.